The ppt-template-creator skill in Anthropic's anthropics/financial-services repository refers to python-pptx placeholder types by number: TITLE is 1, BODY is 2 and OBJECT is 7. The OBJECT number matters for locating the true content start, because that placeholder's `y` value marks where slide content should begin.

```python
for idx, layout in enumerate(prs.slide_layouts):
    for ph in layout.placeholders:
        try:
            if ph.placeholder_format.type == 7:  # OBJECT type
                top = ph.top / 914400
                print(f"Layout [{idx}] {layout.name}: OBJECT starts at y={top:.2f}\"")
        except:
            pass
```